**Q: Our agents have gotten pretty independent, which is great, except that they ping me all day with scattered questions. How do I coach them out of that?**

An Anthropic engineering leader described in the article "Building effective human-agent teams" coached his agents on this once they were more independent. He taught them to treat human attention as a scarce resource, through three habits. The agents were to batch questions so that a person could answer them in a single pass, repeat key context to get a human up to speed quickly, and limit how many things each human sees at once. The article adds that helping agents communicate well ensures they remain helpful and effective.